**Backgrounding and spawn depth at task start (Claude Agent SDK for TypeScript)**

A host that tracks subagents may want to know, as each task begins, whether it is backgrounded and what its spawn depth is. Starting with version 0.3.238, the Claude Agent SDK for TypeScript put that information on the event announcing the task, `task_started`. Subagent tasks received both fields, named `is_backgrounded` and `spawn_depth`. Background Bash tasks received the first one, `is_backgrounded`, as well.